A landscaping-quote generator calls Claude from two code paths, an older one on `/v1/chat/completions` and a newer one on `/v1/messages`, and charges each contractor's Claude organization. A shared logger leaves the request ID blank for half the refusals.

The two endpoints report a refusal differently under Claude Platform OAuth linked billing (beta):

| Endpoint | Error code | Request ID header |
| --- | --- | --- |
| `/v1/messages` | `error.details.error_code` | `request-id` |
| `/v1/chat/completions` | Not sent | `x-request-id` |

A logger that reads only `request-id` misses the IDs from the older path, and one that expects `error.details.error_code` there finds nothing. Have it look for both headers, since a `401` for an access token uses `request-id` on either endpoint. For every refused request, record the request ID together with the whole `error.message`, untruncated.